`run_evaluation`, in the Python Claude Cookbook "Tool evaluation" notebook (September 10, 2025), derives its summary statistics from `results`, the list holding one dictionary per task. Accuracy is the sum of each task's `score` (1 for correct, 0 for incorrect) divided by the number of results and multiplied by 100. The function averages `total_duration` and `num_tool_calls` over the results, and it also sums `num_tool_calls` to get the overall tool call count.

```python
correct = sum(r["score"] for r in results)
accuracy = (correct / len(results)) * 100
average_duration_s = sum(r["total_duration"] for r in results) / len(results)
average_tool_calls = sum(r["num_tool_calls"] for r in results) / len(results)
total_tool_calls = sum(r["num_tool_calls"] for r in results)
```